**Are commercial chats and coding sessions used to train Claude?**

By default, a business's chats and coding sessions stay out of Anthropic's model training. This holds for commercial products such as Claude for Work (Team and Enterprise plans), the Console and the Anthropic API. The default changes only through a deliberate action by the customer. Explicitly reporting materials, for example with thumbs up/down feedback, or explicitly opting in to training allows Anthropic to use the materials concerned. The named route for letting chats or coding sessions be used in training is participation in the Development Partner Program.